Can a spending limit be tightened after a job has begun? The developer of a grant-writing assistant wants to know, because a nonprofit client has moved to a cheaper plan while an agent is still drafting its application.

In Claude Managed Agents (beta), a session created with a budget can have its cap replaced with a new `max_list_cost`, and the replacement may be lower or higher than the current one. One condition applies: the new cap must be strictly greater than the session's consumed list cost, meaning what it has used so far. Amounts are in cents, so "500" is $5. Suppose the current cap is "2000" ($20) and the session has consumed $8. A new cap of "1200" ($12) is valid, and so is "3000" ($30). A cap of "800" is not, because equal isn't strictly greater, and anything below that fails the condition too.